**Before I show a "Save" button next to each file from Claude's Files API, how can I tell which ones can actually be fetched?**

Read the file's metadata and check the `downloadable` field. Content can be fetched only when the metadata shows `"downloadable": true`, which is the case for files created by skills or the code execution tool. In Python:

```python
file = client.files.retrieve_metadata(file_id)
print(file)
```

Files that you uploaded yourself are the other group. They can be referenced by `file_id` in Messages requests, but they cannot be downloaded back, and an attempt returns a 400 error. Show the button only where `downloadable` is `true`, and serve your own uploads from the originals you hold.